The Vanta plugin for Claude includes two specialized skills to start, named List Tests and Fix Test. List Tests is the skill that prioritizes failing compliance tests. Fix Test is the one that writes infrastructure-as-code remediation against local code. Both come with the plugin, which connects Claude to Vanta's security and compliance platform.